**Q: I imported my claude.ai history into Claude Desktop (third-party mode) last week. Since then I've had several new chats on claude.ai and none of them showed up. Is the sync broken?**

Nothing is broken, because there is no sync. In Claude Desktop on third-party (3P), each import is a one-time copy of your claude.ai conversations and projects. New activity on claude.ai after the import doesn't appear in Claude Desktop unless you import again.

To get the newer chats, go to **Settings > Import & export**, click **Import…** and run the wizard once more. Importing from claude.ai again doesn't create duplicates, but any chats and projects you deleted in Claude Desktop since the earlier import will come back.